Stage 6: Maintenance of Anthropic's AI-native SDLC playbook runs headless, meaning Claude works without a human launching the initial steps. Between stages sits an independent confidence gate, which is either a deterministic check or an adversarial reviewing agent. The gate decides whether the previous stage's output continues through the pipeline or is escalated to a human.